**I wrote that our donor process "takes forever" and left out the embarrassing parts. Is that okay for getting Claude's help?**

It will weaken the result. When you describe workflow problems to Claude in Claude.ai, be honest about what's broken and state it concretely. "Takes forever" isn't helpful. A description such as "requires manually copying 200 donor records from Salesforce into Excel, then reformatting each one" gives Claude a specific inefficiency to address. Avoid self-censoring in your workflow improvement template: the more candid you are about pain points, the better the solution Claude can design. Put the awkward manual steps back in.